# `claude -p` in Claude Code

`claude -p` is the non-interactive way to run Claude Code, Anthropic's coding agent. It takes a prompt on the command line, runs once, and prints the result:

```bash
claude -p "your prompt"
```

This single-run form suits CI (continuous integration) hooks, pre-commit checks, and piping into other tools. Authentication comes from either your logged-in session or the `ANTHROPIC_API_KEY` environment variable. For CI runs, API-key auth is the preferred of the two.